# Onboarding memo: web fetch settings for new developers

Welcome to the team. Web fetch lets Claude retrieve the full content of webpages and PDF documents, and you will meet it in two Claude Platform products that configure it differently.

**Messages API.** Nothing is fetched until you add a `web_fetch` tool to the request's `tools`. That tool definition holds the settings: `max_uses` (a cap on the number of fetches), domain lists, `citations` and `max_content_tokens`.

**Managed Agents.** Web fetch is part of the agent toolset and is already on once you add that toolset. You restrict it through the toolset's `web_fetch` entry, which takes domain lists and `max_content_tokens`. Write domains only, since domain lists here cannot include paths. Three settings are missing in this product: `max_uses`, `citations` and `cache_control`. If a feature depends on cited passages or a fetch cap, build it on the Messages API, which accepts `citations` and `max_uses` on the tool.

**Models.** Every Claude model supports web fetch, so the choice of model will not rule it out.

**Data handling.** The tool is eligible for zero data retention (ZDR), with these conditions:

- Restrictions apply to Covered Models.
- Website publishers might keep request data, such as fetched URLs and request metadata, according to their own policies.
- `web_fetch_20260209` and later versions use dynamic filtering, in which Claude writes and runs code to filter fetched content before it reaches the context window. For that reason they are not eligible for Legacy ZDR or EFS ZDR by default. Setting `"allowed_callers": ["direct"]` on the tool turns dynamic filtering off.